Four auction houses are queued for setup at a lot-description writer that runs Claude through Amazon Bedrock. Each wants control over where retained prompts and responses are stored. The engineer planning the work notices that one of them also buys API access from his company.

What they're asking for is Enterprise Frontier Safeguards (EFS). On Amazon Bedrock its onboarding is repeated for every end customer who uses it, so four auction houses mean four separate runs. Each run starts only after that customer's S3 bucket and KMS key have been chosen or set up.

The house that buys API access needs an extra look first. Anthropic has separate guidance, to be read before onboarding, for three kinds of end customer: one who already has a user profile (the record identifying them to Anthropic), one who buys API access from the platform, and one who serves Claude to customers of their own.